Finding the cost code in a report row takes three steps down from `group`: first `tags`, then `claude_project`, then the tag key itself. Usage from an untagged claude.ai project, or from no project at all, has no value there, so this Python SDK lookup guards each step:

```python
tags = row.group.tags or {}
cost_code = tags.get("claude_project", {}).get("cost_code")
```

Here `row` is one row of a beta Usage and Cost Analytics API report by project and project tag (Claude Enterprise only). The full path is `group.tags.claude_project.cost_code`, while the project ID sits at `group.claude_project_id`.